Prompt injection and data exfiltration are the most significant risks of using skills, the directories of instructions, scripts, and resources that Claude loads in claude.ai and the Claude desktop app. Prompt injection allows Claude to be manipulated into executing unintended actions. Data exfiltration is caused by malicious package code or by prompt-injected data leaks. Because of these two risks, a user should install skills only from trusted sources.